`managed_auth_distinct_user_count` and `individual_auth_distinct_user_count`, returned by the beta Claude API endpoint Get Connector Usage (`GET /v1/organizations/analytics/connectors`; Claude Enterprise, `read:analytics` key), are null, never 0, in four cases. Managed-auth reporting is not enabled for the organization; the value cannot be attributed to the row; no credentialed requests and no managed-token mint events (a managed credential being provisioned for a user's connector use) were observed that day; or the day predates 2026-07-01, since the data is forward-only with no backfill. Once such requests or events were observed and attributed, both fields populate, and an empty bucket shows 0.